**Only getting 20 Claude Academy enrollments back. How do I get the rest?**

Twenty is the default page size of the List Academy Enrollments endpoint, which is open to Claude Enterprise organizations with an Admin API key that has the `read:academy` scope. The optional `limit` query parameter sets the number of items per page and accepts values from 1 to 1000.

For further pages, read `next_page` from the response. It's either a string token or null. When it's a string, send it as the optional `page` parameter in the next request:

```bash
curl "https://api.anthropic.com/v1/organizations/academy/enrollments?limit=1000&page=$NEXT_PAGE" \
    -H 'anthropic-version: 2026-10-21' \
    -H "Authorization: Bearer $ANTHROPIC_API_KEY"
```

Here `$NEXT_PAGE` holds the `next_page` value from the previous response.